Hikers chat with a wilderness-survival guide bot over several turns. It is written in Go, uses Claude Fable 5.2 (`claude-fable-5-2`), and runs on a platform other than the Claude API or Claude Models on Google Cloud (Anthropic managed). The developer wants declined questions passed to another model without wrapping every call by hand.

The server-side `Fallbacks` parameter is documented only for those two platforms, so the fit here is the client-side refusal fallback in the Claude Go SDK's `lib/betafallback`. It has two parts:

- The middleware, registered with `option.WithMiddleware(betafallback.BetaRefusalFallbackMiddleware(...))`.
- The state, kept per conversation with `betafallback.WithBetaFallbackState(&betafallback.BetaFallbackState{})`, so each hiker's chat has its own.

Placement matters when the client uses a `bedrock.With...` or `vertex.With...` option. The middleware goes to `anthropic.NewClient` before that option. Listed after it, or attached to a single call, it silently does nothing.